**The durable call record for async tools clients**

A call record is what keeps a Claude Managed Agents client from repeating a tool call in a session with async tools. It takes two writes: the call's event ID before the tool starts, and the result before it is sent. Both go to storage that outlives the client, so an in-memory set is not enough. "Reference: Custom Tool Loop", the sample loop provided for Python and TypeScript, works with async tools yet keeps no record of this kind. Add one to it unless your tools are safe to repeat.